**Claude Haiku 4.5 in the Meridian demo: 84% to 100%**

Claude Haiku 4.5 scored 84% on a 50-case report-extraction eval in Claude Academy's August 2026 demo for the fictional consultancy Meridian, below the 90% accuracy floor Meridian required before using a model. Two prompt changes followed: stating when null is the right answer and asking for the supporting quote first. On the rerun Haiku 4.5 scored 100%, and missing-risk cases (reports with no risk section) rose from 50% to 100%. Results will differ on newer models.